**Does Claude Desktop ever reconnect to an SSH machine by itself?**

*Our cleanup job deletes dev boxes overnight and the names go back into a pool. Nobody's at their desk then, so I assumed nothing could reach a replacement machine.*

An empty desk doesn't prevent it. Claude Desktop can connect unattended to a machine made by an `sshHostCommands` command, the setting that lets users create remote machines with your tool. Suppose a user sent a message while the host was unreachable, and your tool then assigns that host name to a fresh machine. The message can be delivered to the new machine. Before the tool deletes a box, have its users stop using it in Desktop: archive its sessions, replace the machine or remove the entry if it's the entry's newest machine, delete remaining connections, and restart Desktop.